A finance lead at a startup is making a blank template that colleagues will fill in whenever they load many transactions into TRES Finance. He needs the first line of the file to be exactly right before he shares it.

The tres-upload-tx-header-validation skill, from the TRES Finance plugin for Claude Code, gives the exact header row that the TRES Finance bulk transaction CSV upload requires:

```
Year,Month,Day,Time,Organizational Wallet,Participating Wallet,Network,Direction,Financial Action,Asset Identifier,Amount,Fiat Value,Fiat Currency,Transaction Hash,Transfer ID,Function Name,Method ID
```

The row has 17 columns. It opens with four date and time columns, then the two wallet columns, and closes with `Transaction Hash`, `Transfer ID`, `Function Name` and `Method ID`. He should paste this line unchanged, because TRES checks headers against these display names and fails the upload with "Missing required column(s): ..." when the names are wrong.